Samir, a hobbyist who tracks his marathon training in a Go program, has written a request asking Claude for a pacing tip. He discarded the second return value to keep the code short, and now he cannot tell whether the call failed or where the answer is stored.

In the Anthropic SDK for Go, `client.Messages.New` hands back two values: a message and an error. The error is examined first with `err != nil`. Once that check passes, the reply is read from `message.Content`:

```go
message, err := client.Messages.New(context.TODO(), anthropic.MessageNewParams{
	MaxTokens: 1024,
	Messages: []anthropic.MessageParam{
		anthropic.NewUserMessage(anthropic.NewTextBlock("Give me one pacing tip.")),
	},
	Model: anthropic.ModelClaudeOpus5_6,
})
if err != nil {
	panic(err.Error())
}
fmt.Printf("%+v\n", message.Content)
```

Samir keeps both return values, creates `client` with `anthropic.NewClient`, and imports `context` and `fmt` alongside the SDK.